**Glossary: five terms from the Claude Managed Agents API**

The entries below describe Claude Managed Agents, which is in beta and requires `anthropic-beta: managed-agents-2026-04-01`. An agent is a saved configuration, and each session references one.

**Create-only setting.** This is a value that has to be chosen when CreateSession (`POST /v1/sessions`) is called. `vault_ids` is one: sending it in an update is rejected. The presence of a `budget` is another, because a session that was created without one can never be given one.

**Live preview.** The term covers the `event_start` and `event_delta` events on a session's server-sent events stream. They are opt-in. A client asks for them by adding the optional `event_deltas[]` parameter to StreamEvents (`GET /v1/sessions/{session_id}/events/stream`), set to `agent.message` or `agent.thinking`.

**Optimistic concurrency.** An update is accepted only if the resource is still at the version the caller names. In UpdateAgent (`POST /v1/agents/{agent_id}`), the caller turns this on by sending `version`, which must be at least 1. A version that does not match produces a 409 response.

**Session-local override.** A change of this kind affects a single session instead of the saved agent. UpdateSession (`POST /v1/sessions/{session_id}`) accepts `agent.tools` and `agent.mcp_servers` as such overrides, and the session has to be `idle` at the time. `title` and `metadata` are edited through the same call.

**Terminal state.** This is a state with no way back. ArchiveAgent (`POST /v1/agents/{agent_id}/archive`) puts an agent there: it turns read-only, new sessions cannot reference it, and nothing unarchives it. Sessions that already use the agent continue.